Whenever a reporter hands her a summary of an overseas crisis, the night editor, Leilani, asks the same three things: where did this come from, when was it observed, and what do we not know? A summary that drops those details is one she cannot check.

The World Monitor plugin for Claude, which supplies global intelligence from the World Monitor MCP server, includes skills aimed at those three points. According to its Claude marketplace listing, the plugin comes "with skills that keep sources, observation times and data gaps in every answer."

The three items line up with Leilani's questions. Sources say where a piece of information came from, observation times say when it was observed, and data gaps mark where information is missing. The listing's claim is that World Monitor's skills retain all three in every answer, whether the topic is armed conflict, natural hazards or a market snapshot.